Two chained calls power a gardening advice app: the first finds links, glue code picks one, and the second reads it. The developer would like to delete the glue code while keeping separate caps on lookups and page reads.

A single Messages API request can list both the web search tool and the web fetch tool, which retrieves a page's full content. In the Python SDK:

```python
client = anthropic.Anthropic()

response = client.messages.create(
    model="claude-opus-5-6",
    max_tokens=4096,
    messages=[
        {
            "role": "user",
            "content": "Find recent guides on tomato blight and analyze the best one",
        }
    ],
    tools=[
        {"type": "web_search_20250305", "name": "web_search", "max_uses": 3},
        {
            "type": "web_fetch_20250910",
            "name": "web_fetch",
            "max_uses": 5,
            "citations": {"enabled": True},
        },
    ],
)
```

Each entry has its own `max_uses`, so this request permits three searches and five fetches. The `citations` setting sits on the web fetch entry, where it is switched on with `{"enabled": True}`.